**Requests succeed, so is the migration finished?**

Error-free responses from `claude-fable-5-2` show that the request format is valid, but three items remain. Instructions written for earlier models, including system prompts and skills, need a review. Cost and latency need fresh baselines, and prices differ: Claude Fable 5.2 input is $8 USD per million tokens against $5 USD for Claude Opus 5. Lastly, the effort levels need retesting on your own evals, an exercise called an effort sweep.